**Q: Checking my notes: in the Zoom plugin's Linux Video SDK bot, the cloud recording, proxy and SSL certificate callbacks are all present but left empty. Correct?**

Correct. The `BotDelegate` class in the session-join example of the Zoom plugin (anthropics/knowledge-work-plugins) overrides these `IZoomVideoSDKDelegate` methods as stubs with `{}` bodies. For recording, it stubs `onCloudRecordingStatus` and `onUserRecordingConsent`. For network and security, it stubs `onProxyDetectComplete()`, `onProxySettingNotification`, `onSSLCertVerifiedFailNotification` and `onUserVideoNetworkStatusChanged`.

```cpp
virtual void onCloudRecordingStatus(RecordingStatus, IZoomVideoSDKRecordingConsentHandler*) override {}
virtual void onUserRecordingConsent(IZoomVideoSDKUser*) override {}
virtual void onProxyDetectComplete() override {}
virtual void onProxySettingNotification(IZoomVideoSDKProxySettingHandler*) override {}
virtual void onSSLCertVerifiedFailNotification(IZoomVideoSDKSSLCertificateInfo*) override {}
virtual void onUserVideoNetworkStatusChanged(ZoomVideoSDKNetworkStatus, IZoomVideoSDKUser*) override {}
```

Among these six, `onProxyDetectComplete()` is the only one without parameters.